The heads-up component of Meeting Memory by Grain, a Claude marketplace plugin, gives the user a heads-up drawn from Grain meeting history. According to the plugin's listing, it applies when the user's work names a specific person, company, account or project. The user does not have to ask about meetings for heads-up to apply.